A systems engineer at a video production house is sizing memory for a compositing tool that takes frames from the Zoom Video SDK on Windows. Her tool must handle both full-HD pictures and small low-resolution ones, so she needs exact byte counts for each.

The Raw Video Capture example in the partner-built Zoom plugin (Anthropic's knowledge-work-plugins repository) lists buffer sizes for YUV420 (I420), a format with a brightness plane Y and two color planes U and V. A 1080p (1920×1080) frame totals 3,110,400 bytes: 2,073,600 for Y and 518,400 each for U and V. A 360p (640×360) frame totals 345,600 bytes: 230,400 for Y and 57,600 each for U and V. Both follow the same rule. Y takes width × height bytes, U and V each take a quarter of that, and the total is width × height × 1.5 bytes.